A grocery-delivery company prototyped a web-ordering agent on the Claude API with Claude Sonnet 5.6. Production will run on Amazon Bedrock, and the developer expects to copy the model choice across unchanged.

The model needs a second look. On Amazon Bedrock, the browser use tool (`browser_toolset_20260801`), which lets Claude operate webpages in the application's browser, is available through the Messages API on ten models: Claude Fable 5.1, Mythos 5.1, Fable 5, Mythos 5, Opus 5.5, Opus 5, Opus 4.8, Sonnet 5.5, Sonnet 5, and Haiku 5.5. Four models that support the tool on the Claude API are absent: Claude Fable 5.2, Mythos 5.2, Opus 5.6, and Sonnet 5.6. The developer could pick Claude Sonnet 5.5 from the Bedrock list. Amazon Bedrock (bedrock-runtime) is a separate entry with a different list, and that one does include Claude Sonnet 5.6.